Intuit QuickBooks, PayPal, HubSpot, Canva, Docusign, Google Workspace and Microsoft 365 share a role in one Anthropic product. Anthropic calls them its "original, and continued, partners" for the offering it launched in May to put Claude inside the tools that owners depend on. The offering in question is Claude for Small Business, which later gained additional integrations beyond this first group.